Suppose you want a test run such as `pytest -x` to proceed in the background under Claude Code, with no Claude conversation involved. Claude Code can launch a plain shell command as a background job from your terminal. Use the background flag `--bg`, add `--exec`, and supply the command after it:

```bash
claude --bg --exec 'pytest -x'
```

What starts is a job that runs the command, not a Claude session.